The scientific-problem-selection skill, part of the bio-research plugin in Anthropic's knowledge-work-plugins GitHub repository, is a conversational framework that helps scientists choose research problems. It lists five outcomes that a scientist can expect immediately after completing its workflow. These are a clear project vision, an honest risk assessment, contingency plans, communication materials that are ready, and confidence in the choice of problem. The skill files this group under the heading "Immediate (After Completing Workflow)".